How often does a board game rules bot actually go online? Its maintainer has been guessing by scanning replies for phrases like "I'll search for", which misses cases and overcounts others.

The Claude Messages API states the number directly. When a request uses the web search tool, the response's `usage` object includes `server_tool_use.web_search_requests`, next to the token counts:

```json
{
  "usage": {
    "input_tokens": 105,
    "output_tokens": 6039,
    "cache_read_input_tokens": 7123,
    "cache_creation_input_tokens": 7345,
    "server_tool_use": {
      "web_search_requests": 1
    }
  }
}
```

Here one search ran. Logging `usage.server_tool_use.web_search_requests` for every response gives the maintainer a search count per question, and logging `input_tokens`, `output_tokens`, `cache_read_input_tokens` and `cache_creation_input_tokens` covers the token side. Both matter for cost, since web search usage is charged in addition to token usage.